The client-report skill in Anthropic's anthropics/financial-services repository, which generates client-facing performance reports, gives Claude a rule for picking the benchmark a portfolio is compared against. Its wording is: "Benchmark selection matters — use the benchmark from the IPS, not whatever looks best". IPS stands for investment policy statement.